**Q: How do I actually switch my Zoom app into Team, Presentation or Camera mode?**

Call `zoomSdk.runRenderingContext(options)` from the Zoom Apps SDK Layers API. Its `view` option is required and is either `"immersive"` or `"camera"`. The optional `defaultCutout` sets the default cutout shape for all `drawParticipant()` calls made in that context. Team mode is immersive with the `person` cutout, which removes backgrounds. Presentation mode is immersive with the `rectangle` cutout, which keeps backgrounds. Camera mode uses the `camera` view and affects only the user's own video stream.

```javascript
// Team mode
await zoomSdk.runRenderingContext({ view: 'immersive', defaultCutout: 'person' });

// Presentation mode
await zoomSdk.runRenderingContext({ view: 'immersive', defaultCutout: 'rectangle' });

// Camera mode
await zoomSdk.runRenderingContext({ view: 'camera' });
```